A parking-garage support bot has a reconciliation script that finds two Anthropic records for one garage operator, created seconds apart. The developer is about to write logic for picking the "real" one.

The records are user profiles, one per end customer on the Claude API. The SDK can retry a request that times out, so a single create call can produce two. No selection logic is needed: the ID that came back in the response is the one to store and send.

```python
client = anthropic.Anthropic()

profile = client.user_profiles.create(
    external_user_details={"reference_id": "cust-8f2a1c", "country": "US"},
)

print(profile.id)
```

In this Python example, `profile.id` goes on the operator's customer record, and service instances read it from there instead of creating their own. The leftover user profile does no harm, and the developer can delete it.